**Finding product-level numbers or user feedback for a Claude organization**

Suppose the Owner of a Claude Team plan wants figures for Claude Code alone, or wants to hear from users about their experience. Each need has its own option: Chat, Claude Code, Claude Design and Cowork each give analytics for that product, and Surveys asks users directly. All of them sit next to the Overview page under Analytics. Owners and Primary Owners on Team and Enterprise plans get there through the menu behind their initials, in the lower left corner.